A custom tool in Claude Managed Agents is one whose execution happens in the developer's own code. The session announces a call with an `agent.custom_tool_use` event that carries the tool's `name` and `input`. When the call is permitted, the client invokes its own function and returns the output in a `user.custom_tool_result` event. In this TypeScript example, which uses the SDK's beta namespace, `callTool` is a function that the developer writes:

```typescript
const output = await callTool(event.name, event.input);
await client.beta.sessions.events.send(session.id, {
  events: [
    {
      type: "user.custom_tool_result",
      custom_tool_use_id: event.id,
      content: [{ type: "text", text: output }],
    },
  ],
});
```

Whether a call is permitted depends on the event's `evaluated_permission` field.